**Q: ClinicalTrials.gov connector for Claude: just a search box, or more?**

More. The connector gives Claude six primary tools, each reaching a different dimension of the trial data:

- `search_trials` finds trials by condition, intervention, location, sponsor, status and phase.
- `get_trial_details` retrieves the protocol information for one trial by its NCT identifier.
- `search_by_sponsor` finds trials funded by a company or institution.
- `search_investigators` identifies principal investigators and research sites.
- `analyze_endpoints` compares outcome measures for one trial or across many.
- `search_by_eligibility` screens trials by age, sex and keywords in the eligibility criteria.

Of the six, `search_trials` is the primary discovery tool.